**The new CA's fingerprint after going back to the old CA**

The new certificate authority's (CA's) fingerprint belongs on your list of CAs in use when you went back to a Claude Enterprise MCP tunnel's old CA and a proxy, including one on an added host, might still serve a certificate from the new one. As an alternative to adding it, first finish going back to the old CA on each host. The list is what an Owner compares before revoking a CA. Research preview tunnels need release 3.0.0 or later.